Zero data retention (ZDR) does not cover memory stores, the beta Claude Managed Agents feature that gives agents persistent memory across sessions. Their ZDR status is "Not eligible", with a single exception for self-hosted Managed Agents under Legacy ZDR. Managed Agents sessions are stateful resources, so a session's transcript is not discarded when the session finishes. It persists until the developer deletes it.